**Can someone show me a curl command for deleting a Claude project with the Compliance API? Also not sure where the key goes.**

This command calls the Delete project endpoint of Anthropic's Compliance API:

```bash
curl https://api.anthropic.com/v1/compliance/apps/projects/$PROJECT_ID \
    -X DELETE \
    -H 'anthropic-version: 2026-10-21' \
    -H "Authorization: Bearer $ANTHROPIC_COMPLIANCE_API_KEY"
```

Set `$PROJECT_ID` to the project's ID as the list endpoint returns it, such as `claude_proj_abc123`. Your compliance API key, held here in `$ANTHROPIC_COMPLIANCE_API_KEY`, travels as a Bearer token in the `Authorization` header. The other header sets `anthropic-version` to `2026-10-21`.

Running it hard-deletes the project and its associated data. If the project still has chats attached, you get a 409 instead.